**Design note: host launchers and resumed sessions in Claude Desktop**

An SSH host's managed settings can name a launcher, and Claude Code on that host is then started through it. Teams that maintain one should know how it affects resuming saved sessions in Claude Desktop SSH remote sessions.

*Routing.* A launcher that points requests at a proxy or gateway has to send resumed sessions to Amazon Bedrock's own address. Otherwise users can see `Resumed sessions need Amazon Bedrock's own address, which isn't set on the host.` The SSH user's environment can cause the same error: unset `AWS_ENDPOINT_URL`, `AWS_ENDPOINT_URL_BEDROCK` or `AWS_ENDPOINT_URL_BEDROCK_RUNTIME` when its value isn't an Amazon Bedrock endpoint.

*Credentials.* `Claude Code on <host> had no working credentials` is resolved by a fresh sign-in on the host, such as the company sign-in behind the launcher's credential, followed by **Try again**.

*Unfinished checks.* After `A check on the host didn't finish.`, the user retries. The launcher needs checking if the message returns.

*Log results.* For Linux and macOS hosts, the device's `main.log` has a line on whether conversations on the host may be resumed, and its last word is the result. Several words involve launchers:

- `no_list_in_force` can mean that a launcher doesn't pass on every option. Its other cause is managed settings that lack both `"parentSettingsBehavior": "merge"` and an `allowedProviders` list. In both cases no provider list is in force.
- `install_lacks_launcher`, `host_goes_by_launcher` and `launcher_file` report a launcher that locates Claude Code itself.
- `launcher_not_told` appears when the host's managed settings can't be read, when the launcher that they name can't be used, or when the host gave no answer about it.